An engineer adding status messages to a security audit assistant on `claude-fable-5` assumes that interleaved thinking must be set up first, and plans to search inside the reasoning for the status sentence. Neither step is needed.

Progress updates (beta) are notes that Claude writes between tool calls. They appear with or without interleaved thinking, and one response can contain both. Each update is a `thinking` block of its own with its own signature, separate from any reasoning block:

```json
[
  {
    "type": "thinking",
    "thinking": "Tokens in auth.py last an hour. Checking whether session.py refreshes them.",
    "signature": "Es8CCkYICxIM..."
  },
  {
    "type": "tool_use",
    "id": "toolu_01A09q90qw90lq917835lq9",
    "name": "read_file",
    "input": { "path": "session.py" }
  }
]
```

To receive text in that first block and know that it is an update, the engineer sets thinking `display: "updates"` and sends the beta `thinking-display-updates-2026-08-18`.